Writing onboarding notes for new engineers, Felix wants each workspace's entry to say where its model requests may run and what applies when a request leaves that unstated. He would like to pull this from the record of each workspace's creation.

The `platform_workspace_created` activity in the Claude Compliance API feed, `GET /v1/compliance/activities`, has two optional fields about these locations, called inference geos. An excerpt:

```json
{
  "type": "platform_workspace_created",
  "workspace_id": "wrkspc_01HX...",
  "allowed_inference_geos": "global,us",
  "default_inference_geo": "us"
}
```

`allowed_inference_geos` is a single comma-separated string, not an array, listing the geos the workspace allows. It reads "unrestricted" when every geo is allowed, so Felix checks for that word before splitting on commas. `default_inference_geo` is the geo the workspace uses when a request does not specify one.